**Q: Does `k12-lesson-differentiation` paste every math misconception from the Knowledge Graph straight into the plan? That's what I assumed.**

No. Anthropic's `k12-lesson-differentiation` skill narrows and rewrites them. It has Claude call the Learning Commons Knowledge Graph with the resolved standard's identifier:

```
find_misconceptions_for_standard(caseIdentifierUUID, subject="Mathematics")
```

From the results, Claude is told to extract the 3 most relevant misconceptions. For each one it keeps only two parts, the student behavior and the teacher move, and it rewrites them in its own words. If the call returns no results, the skill directs Claude to draft 3 misconceptions from training knowledge.